**Q: A colleague told me that redacting a memory version in Claude Managed Agents on Amazon Bedrock is a POST to a special sub-path and not a DELETE. Were they right?**

Your colleague is right. The beta Amazon Bedrock Memory Stores API has a dedicated redact endpoint for memory versions, formed by adding `/redact` to the path of the version:

```
POST /anthropic/v1/memory_stores/{memory_store_id}/memory_versions/{memory_version_id}/redact
```

The path needs two identifiers: `memory_store_id` for the memory store and `memory_version_id` for the version being redacted. Without the `/redact` suffix, the path is the one used with GET to retrieve that memory version.